**First week with Claude Platform! My test script uploaded a pile of junk files. How do I see what's there and clean it up?**

The Claude Files API covers both steps. `GET /v1/files` (ListFiles) lists your files, and `DELETE /v1/files/{file_id}` (DeleteFile) deletes the file whose ID you put in the path. Your script's uploads went to the same path as the list call, with a different method: `POST /v1/files` (UploadFile).

```http
DELETE /v1/files/{file_id}
anthropic-version: 2026-10-21
x-api-key: <key>
```

Each request needs an `anthropic-version` header and an API key, sent either in `x-api-key` or as `Authorization: Bearer <key>`. No `anthropic-beta` header is needed, since the Files API is out of beta.